Anthropic's Code Modernization Playbook gives organizations five capabilities to assess when choosing an agentic coding solution for legacy code modernization. They are deep codebase awareness, working with all of a team's existing tools, flexible deployment, security by design, and advanced features. According to the playbook, these capabilities determine whether a tool can handle the complexity of real-world legacy systems.